SEP-1865, the proposal for the MCP Apps extension to the Model Context Protocol created on 2025-11-21, has reached Final status. It is preserved as a historical record of the design as it was accepted. Any change made to the protocol after finalization does not appear in it, so the current MCP specification and its changelog are where the authoritative requirements are found.